**Where SDK updates went after Claude Code 2.0.25**

Developers who wanted to keep receiving SDK updates had to migrate once Claude Code 2.0.25 came out, because that version took out the legacy SDK entrypoint. A guide to the move was published at https://platform.claude.com/docs/en/agent-sdk/migration-guide. The destination that the Claude Code changelog named for future SDK updates was the package `@anthropic-ai/claude-agent-sdk`.